**I heard Syracuse set up forums where employees can raise worries about AI, and that they go beyond cheating. Is that right?**

Yes. Syracuse University created what it calls Communities of Practice, which are open forums for any faculty or staff member. People can come to talk about cheating, mental health, sustainability, or whatever else concerns them about AI. Jeff Rubin, the university's Senior Vice President and Chief Digital Officer, described them in Anthropic's customer Q&A about giving Claude to Syracuse's students, faculty and staff. According to Rubin, the forums include psychologists, education researchers and technologists, and their charge is to help the university create guidance and to inform the community.